**Claude Code Remote**

Claude Code Remote is an MCP server that Anthropic's control plane attaches to Claude Code cloud sessions. It belongs to Anthropic rather than being something the operator configures. Claude calls its tools for four kinds of work: creating cloud scheduled tasks, starting and steering other cloud sessions, attaching more repositories, and following pull request activity. Operators of self-hosted environments, which run cloud sessions on their own runners in public beta on Team and Enterprise plans, can turn these built-in session tools off with deny rules.